The developer of a pharmacy-inventory assistant writes a helper that builds Claude usage queries from a single list of names, reusing each name both to narrow the report and to split it. In review, a teammate warns that the spellings differ.

On `/v1/organizations/usage_report/messages` (legacy Usage and Cost API, Claude Console organizations, Admin API credentials), every filter parameter ends in square brackets: `api_key_ids[]`, `workspace_ids[]`, `models[]`, `service_tiers[]`, `context_window[]`, `inference_geos[]` and `speeds[]`. Note that `context_window[]` has no final "s".

For data residency and speed, the filter name is plural while the grouping value is singular:

```text
inference_geos[]=us      group_by[]=inference_geo
speeds[]=fast            group_by[]=speed
```

The helper therefore needs separate lists for filter names and `group_by[]` values. If it were the start of a new integration, the beta Usage and Cost Analytics API would be the API to target.